**`URL` and `Name`: the server entry of the Go MCP connector**

`URL` and `Name` are the two values set on `anthropic.BetaRequestMCPServerURLDefinitionParam`, the Anthropic Go SDK type that fills `MCPServers` for the Claude API's beta MCP connector. `URL` gives the server's address. `Name` is the identifier that the toolset in `Tools` must repeat in its `MCPServerName` field.

```go
MCPServers: []anthropic.BetaRequestMCPServerURLDefinitionParam{
    {URL: "https://mcp.example.com/mcp", Name: "my-server"},
},
Tools: []anthropic.BetaToolUnionParam{
    {OfMCPToolset: &anthropic.BetaMCPToolsetParam{MCPServerName: "my-server"}},
},
```